HIPAA readiness requires a Business Associate Agreement (BAA) with Anthropic, and having a BAA limits where Enterprise Frontier Safeguards (EFS, in beta) is offered. With one, EFS is not currently available on Amazon Bedrock or on Claude Models on Google Cloud (Google managed). A company that already uses EFS on either of those should ask its Anthropic account team before it turns on HIPAA readiness.